A backend engineer at a logistics firm has to change a billing module she has never opened. Last time she let Claude Code read files and edit them in one long session. She wants the reading done separately, so that editing starts from a complete understanding.

Subagents fit this need. In Claude Code, a subagent is an isolated Claude instance with a context window of its own. It accepts a task, carries it out, and hands back only the final result to the parent. Anthropic's May 14, 2026 article "How Claude Code works in large codebases" reports that some teams do this once their harness (the CLAUDE.md files, hooks, skills, plugins and MCP servers around the model) is in place. They start a read-only subagent that maps the subsystem and writes its findings to a file, and the main agent then makes the edits with the full picture.